A code review bot's long turn halts with an error while test runs are still underway. Its developer has been holding back user messages, afraid that a new one would wipe out those runs.

With Claude Managed Agents (beta) and async tools, the runs are scripts that make the agent's tool calls. On the primary thread, several stops let new calls run and leave scripts open when your next message arrives:

* `billing_error`
* The tool use limit, `tool_use_limit_reached_error`
* The compaction limit, `compaction_limit_reached_error`
* Another `exhausted` error from a model request, meaning a `session.error` event whose `retry_status` has the type `exhausted`

After any of these, the bot can forward the message, and the agent can read it before the scripts end. One caveat applies after a `billing_error`: the `auto` permission policy can deny a call because of that error.